**An "already exists" error while following setup steps**

Kwame joined a payments team last week and is working through a teammate's onboarding notes. He runs the line that connects Claude Code to the team's error tracker and gets a failure. He had forgotten running the same line on his first day.

```bash
claude mcp add --transport http sentry https://mcp.sentry.dev/mcp
```

The `claude mcp add` command registers an MCP server, an external tool that Claude Code uses through the Model Context Protocol, under a name and at a scope such as local, project or user. Adding the same name at the same scope a second time fails. Kwame sees:

```text
MCP server sentry already exists in local config
```

His earlier entry is already there, so he skips the add step. He moves on to running `/mcp` at the Claude Code prompt and logging in through the browser.